Grace keeps a change log for her museum's ticketing systems. Each time her script takes an automated account out of a workspace, she wants a line saying which account and which workspace the call covered.

The success response of the Claude API's Delete Service Account Workspace Member endpoint (`DELETE /v1/organizations/workspaces/{workspace_id}/service_accounts/{service_account_id}`, called with an `org:admin` OAuth access token) gives her three fields:

```json
{
  "service_account_id": "service_account_id",
  "type": "service_account_workspace_member_deleted",
  "workspace_id": "workspace_id"
}
```

The `type` is `service_account_workspace_member_deleted`, and the two IDs are the ones named in the delete request. Grace's log should say "removal requested" rather than "access ended", because a 200 also comes back when the membership was already removed, or when the request hit the implicit default-workspace membership, which persists.